`Upload` and `Download` are two methods on `client.Files` in the Anthropic C# SDK (12.41.0 or later, no beta header). `Upload` accepts a `FileUploadParams` and produces a `FileMetadata`. `Download` accepts a file ID string and produces an `HttpResponse`. Each call is awaited. The types for the Claude Files API live in the namespace `Anthropic.Models.Files`.

```csharp
using System.IO;
using Anthropic;
using Anthropic.Models.Files;

AnthropicClient client = new();

FileMetadata meta = await client.Files.Upload(new FileUploadParams
{
    File = File.OpenRead("doc.pdf"),
});

using var download = await client.Files.Download("file_011CNha8iCJcU1wXNR6q4V8w");
```